**Q: I want all my Claude Code mods off for good, not only for one session. Is there a setting, and does it have side effects?**

Set `disableAllHooks` to `true` in `~/.claude/settings.json`:

```json
{
  "disableAllHooks": true
}
```

This turns off every mod you installed. (A mod is a plugin whose event handlers run inside Claude Code.) There are three things to know first. Your settings hooks, meaning the shell command, HTTP request, or prompt hooks you configure in a settings file, stop too, and so does your custom status line. Whatever your organization manages keeps running. Finally, a settings file in the project can override your `true`. Undo the change to turn your mods back on.